**My Claude API invoice shows a negative number next to "Applied balance". Nice, did we get a discount?**

It isn't a discount, and it isn't a new charge either. An "Applied balance" line means that a balance already sitting on your account was automatically applied to this invoice, reducing the amount due. A negative applied balance is credit being used. So the pricing of your Claude API usage hasn't changed, and an existing credit, such as one from an overpayment, simply covered part of the bill. For example, with an invoice total of $100 and an applied balance of -$20, the amount due is $80 and you've used $20 of credit.